A file called `role.md` sits in the folder of the `claude-security` skill inside the Claude Security plugin, and another of the plugin's skills refers to it with an @-reference as its closing line:

```markdown
@${CLAUDE_PLUGIN_ROOT}/skills/claude-security/role.md
```

The skill that closes this way is `ci-review`, the scan run by the plugin's GitHub Action, found at `plugins/claude-security/skills/ci-review/SKILL.md` in anthropics/claude-plugins-official.